Worked example: three parallel sessions in Claude Code's agent view

Suppose a developer has three tasks in progress, each in its own Claude Code session. One session is still working, a second has asked a question and is waiting, and a third has finished. Agent view, a screen in the Claude Code CLI, exists for this kind of situation: it lets someone run several sessions in parallel, move them to the background, and see from one screen which ones need attention, so that none gets lost.

Opening agent view, the developer sees all three sessions in one list. The list is not limited to active work; it covers every session, whether running, waiting on the developer, or done. Each row names the session, shows its most recent response, and notes when the developer last touched it. From the last response, the developer can read what the waiting session asked.

The developer selects the waiting session's row, peeks at its last turn, and types an answer inline. For the finished session, the developer presses Enter on that row, which attaches to the session. The running session needs nothing yet, so the developer leaves it in the list and checks back later.